**Q: How are ports configured when one Rivet project runs several modules?**

Each module gets its own key. For multi-module setups, the Rivet SDK reference in the partner-built Zoom plugin for Claude defines seven port keys:

- `RIVET_CHATBOT_PORT`: Chatbot module
- `RIVET_TEAMCHAT_PORT`: Team Chat module
- `RIVET_USERS_PORT`: Users module
- `RIVET_MEETINGS_PORT`: Meetings module
- `RIVET_PHONE_PORT`: Phone module
- `RIVET_ACCOUNTS_PORT`: Accounts module
- `RIVET_VIDEOSDK_PORT`: Video SDK module

The general `RIVET_PORT` key is meant for a single-module HTTP receiver instead. The reference's example `.env` puts the Chatbot and Team Chat modules on adjacent ports:

```env
RIVET_CHATBOT_PORT=4001
RIVET_TEAMCHAT_PORT=4002
```